**Linked organizations and the Platform Zero Data Retention terms**

Linked organizations affect each other when the Platform Zero Data Retention terms are accepted: accepting in one can also turn on zero data retention (ZDR) in the others. A company that offers ZDR to its customers from more than one organization on Claude Platform must therefore separate eligible traffic from other traffic in all of them before accepting. Unless the organizations are linked, the terms are accepted in each one.